**`error` values in the `api_retry` system message**

The `api_retry` system message of the Claude Agent SDK for TypeScript carries an `error` value and an `error_status`. Version 0.3.150 changed it to report `error: 'overloaded'` for 529 responses and reserved `'rate_limit'` for 429. A consumer that handled 529 with `error === 'rate_limit'` should also match `'overloaded'`, or switch to `error_status === 529`.

```ts
if (message.error === 'rate_limit' || message.error === 'overloaded') {
  // matches 429 and 529
}
```